The maintainer of an open-source code-review bot is writing a compatibility table for its README. Users connect the bot to Claude through whichever provider they already have, and they keep asking whether Claude can reason before commenting on their setup.

That capability is thinking, and it is stable on all of these platforms:

- Claude API
- Claude Platform on AWS
- Amazon Bedrock
- Amazon Bedrock (bedrock-runtime)
- Microsoft Foundry
- Claude Models on Google Cloud (Anthropic managed)
- Claude Models on Google Cloud (Google managed)

Each row in the table can therefore read "stable." For the README's feature notes, thinking is also eligible for zero data retention (ZDR). That line needs its qualifier, because restrictions apply to Covered Models. Reviewing code for bugs is multi-step work, the kind of task that gains most from thinking.